An IT administrator at a small design studio has been asked to issue a credential so a colleague can try a voice assistant example. She has to choose what the credential is allowed to do and wants to know the least that will work.

The ElevenLabs <> Claude cookbook in the claude-cookbooks repository lists four minimum permissions for the ElevenLabs API key: text to speech, speech to text, read access on voices, and read access on models. The first two match the assistant's work of transcribing a spoken question and speaking the reply. For voices and models, the minimum is read access. She creates the key at elevenlabs.io/app/developers/api-keys and ensures all four permissions are present when creating it. The cookbook's troubleshooting steps for API key issues also include confirming that the key has these permissions.